`after_id` is the parameter for paging inside a time window on the Activity Feed of Anthropic's Compliance API. When a response shows `has_more: true`, the window might hold more than one page. Send that response's `last_id` as `after_id` on the next request, and continue until `has_more` is `false`. Choosing a smaller window is the alternative. Here `$LAST_ID` holds the previous `last_id`:

```bash
curl --fail-with-body -sS -G \
  "https://api.anthropic.com/v1/compliance/activities" \
  -H "x-api-key: $ANTHROPIC_COMPLIANCE_ACCESS_KEY" \
  -H "anthropic-version: 2026-10-21" \
  --data-urlencode "created_at.gte=2026-04-20T07:00:00Z" \
  --data-urlencode "created_at.lt=2026-04-20T08:00:00Z" \
  --data-urlencode "limit=5000" \
  --data-urlencode "after_id=$LAST_ID"
```